**Briefing: MCP, OAuth and the files of the Zoom Plugin**

*Subject.* The Zoom Plugin lives at `partner-built/zoom-plugin` in the GitHub repository `anthropics/knowledge-work-plugins`. It is a plugin for Zoom developers, built on workflows written in `SKILL.md` files together with reference material.

*Where MCP appears.* The plugin bundles Zoom MCP servers for Claude to use, and three files relate to MCP. `.mcp.json` defines the bundled Zoom MCP server. `CONNECTORS.md` carries notes about the bundled MCP connectors. The skill at `skills/setup-zoom-mcp/SKILL.md` plans a Zoom MCP workflow for Claude.

*Tokens.* The README says to export bearer tokens for the desired Zoom surfaces before using the bundled MCP servers:

```bash
export ZOOM_MCP_ACCESS_TOKEN="your_zoom_user_oauth_access_token"
export ZOOM_DOCS_MCP_ACCESS_TOKEN="your_zoom_docs_mcp_access_token"
export ZOOM_WHITEBOARD_MCP_ACCESS_TOKEN="your_zoom_user_oauth_access_token"
```

*Where OAuth appears.* Authorization has a separate setup skill. `skills/setup-zoom-oauth/SKILL.md` handles the choice of auth model and redirect flow.

*The rest of the layout.* The Claude plugin manifest is `.claude-plugin/plugin.json`. The user-facing overview is `README.md`. All of the plugin's skills and their supporting references are stored under `skills/`.

*How to adopt it.* According to the plugin's `AGENTS.md`, Claude Code users should install or load the directory as a plugin. For any other agent ecosystem, the same file points to the `skills/` tree as the primary asset to reuse.